`terminated` is one of two conditions that change how `ant beta:sessions connect` (`ant` CLI 1.32.0 or later) behaves in the terminal. The other is deletion of the session. For a Claude Managed Agents session in either condition, the terminal view is read-only. The steering it otherwise offers, such as sending a message, interrupting the agent, or answering a tool approval prompt, is not available there.